Choosing an effort level at the moment an agent is created became possible in Claude Managed Agents with the release of July 22, 2026. The level is treated as part of how the agent's model is configured, so the create-agent request carries it within the `model` object. The name of the key to put in that object is `effort`.